**Importing ChatGPT memories into Configure: that happens on Configure's site, not in a Claude chat, correct?**

Correct. Memories from other AI assistants, ChatGPT among them, come into Configure when you set up your account on configure.dev. They do not come in through Claude. Configure is the portable memory behind the Configure Memory plugin in the Claude marketplace, and the plugin's work inside Claude is different from importing: Claude can show your Configure profile, search it, save facts you ask it to remember, and delete a memory it saved. The import from other assistants belongs to account setup on configure.dev.